**Recording what a migration step cost**

To record a step's elapsed minutes, tokens, subagents and model, Anthropic's Claude Code Migration Kit uses one tab-separated line with a timestamp, such as:

```
3	2026-06-11T14:02Z	21	2035336	35	claude-sonnet-4-6
```

The six columns are `step`, `timestamp`, `wall_clock_min`, `tokens`, `subagents` and `model`. Values appear bare, without `key=` prefixes, and a figure that isn't available is written as `unknown`. The feasibility prompt, `prompts/00-feasibility.md`, appends such a line to `migration/cost-log.tsv`, first creating the file with its header row when it does not exist.